# Self-test: predicting responses from the project tag endpoints

A project tag labels a claude.ai project with a tag key and a value so that Claude Enterprise reports can total usage and cost by that value. The Admin API for these tags is in beta. Each exercise concerns this Python SDK call, which reads a project's tags:

```python
client = anthropic.Anthropic()

project_tags = client.beta.organization.apps.projects.tags.retrieve(project_id)
print(project_tags.tags)
```

**Exercise 1.** An eligible Claude Enterprise organization has never changed a setting to enable the API. Does it have access?

*Yes.* Eligible organizations have nothing to turn on. Access does depend on eligibility, so being on Claude Enterprise doesn't settle the question.

**Exercise 2.** `project_id` names a project that was archived last month and has no tags. What prints?

*`{}`.* Archiving leaves a project's tags readable and settable, and a project without tags has an empty `tags` object. Had the project been deleted, the request would have returned a `404` error.

**Exercise 3.** The project is active, belongs to the caller's organization, and is protected with trusted devices. What happens?

*A `404` error.* The project tag endpoints can't read the tags of such a project, and an update request for it fails the same way.

**Exercise 4.** No member made the project. claude.ai created it for a feature of its own. What happens?

*A `404` error again.* These projects are outside what the endpoints serve.

**Exercise 5.** The project is archived, and a script removes its `team` tag by setting the key to `null`. Does the project's archived state block that change?

*No.* The API treats it like any other project. The archiving to watch is that of the tag key or the value: if either one is archived, the removed tag can't be set again.